Starting from an empty file, a solo developer wants a bike-repair shop's assistant to look up part stock and show its reply live. The first question is what to put at the top of the file.

A streaming tool-use program in the Claude TypeScript SDK needs three imports: the `Anthropic` client class, the `betaZodTool` helper that defines a tool from a Zod schema, and `z` from Zod itself. `new Anthropic()` creates the client. The tool runner, which calls the tools and continues the conversation, is a beta feature reached through `client.beta.messages.toolRunner(...)`.

```typescript
import Anthropic from "@anthropic-ai/sdk";
import { betaZodTool } from "@anthropic-ai/sdk/helpers/beta/zod";
import { z } from "zod";

const client = new Anthropic();

const checkStock = betaZodTool({
  name: "check_stock",
  description: "Check stock for a bike part",
  inputSchema: z.object({ part: z.string() }),
  run: async ({ part }) => `3 in stock: ${part}`,
});

let runner = client.beta.messages.toolRunner({
  model: "claude-opus-5-6",
  max_tokens: 64000,
  tools: [checkStock],
  messages: [{ role: "user", content: "Any brake pads left?" }],
  stream: true,
});
```